**Drew an image with the Zoom Layers API. How do I get rid of it later?**

Keep the value that the draw call gives back. In the Zoom Apps SDK's Layers API, `drawImage()` returns `{ imageId: string }`, and that ID is what `clearImage()` needs in order to remove the image. The Layers API reference in the partner-built Zoom plugin (Anthropic's knowledge-work-plugins repository) shows the two calls in these shapes:

```javascript
const { imageId } = await zoomSdk.drawImage({
  imageData,
  x: 0, y: 0,
  zIndex: 0
});

await zoomSdk.clearImage({ imageId });
```

Here `imageData` is the standard JavaScript `ImageData` object you drew. Store the returned `imageId` for any image you expect to clear.